Gus, who owns a small print shop, hates chores and wants an automation that lifts supplier prices off a website's pages so he never has to click a download button again.

The build-connector skill in Anthropic's Small Business plugin says that recommending a manual export over a fragile screen-level automation is usually the right call, and that owners respect being told. A screen-level workaround breaks whenever the vendor changes their interface, which happens without warning. The skill supplies plain wording for the conversation:

```
This would work, but it's held together with tape — any interface change on
their side breaks it, and you'd have no warning beyond the data stopping.

Before we go there: can you export this manually once a week? Less clever,
but it'll still work next year.
```

For Gus, the trade is a weekly download in exchange for data that keeps arriving.